**Q: Do I have to open Claude Desktop on each laptop and set up the Anthropic-managed Google Cloud provider by hand, or is there some other way?**

In-app setup is only one of four routes. For Claude Desktop on 3P, which is Claude Desktop configured for third-party inference, you can configure the Claude Models on Google Cloud (Anthropic managed) provider in any of these ways:

- In the app
- With MDM (mobile device management)
- With a bootstrap server
- In the Enterprise Admin Console

Whichever route you take, the prerequisites still apply. Each device needs Claude Desktop 19.9903.0 or later (19.28495.1 or later for in-app Google sign-in), and you need a Google Cloud project set up for the service and your Claude workspace ID.